The comic shop's recommendation bot answers slowly, and its part-time developer worries that an automated speed-up might raise the Claude API bill or make the picks worse without anyone deciding so.

The default restrictions of `/claude-api latency-optimize` cover both worries. For cost, the default is "No extra cost": total cost per task stays at or below today's, and paid options count only if savings elsewhere cover them. For quality, the default is "No drop": every change that fits is tested, but only those scoring at least as well as today on the project's eval (its quality test set) are kept, allowing for normal run-to-run noise.

Each appears as the first option of its multiple-choice question, labelled "(Default)". The quality question depends on having an eval. Without one it is skipped, and results are labeled "quality not checked".